# Events, people and sessions: the counts in a plugin usage row

A row from the Claude API's Get Plugin Usage endpoint (`GET /v1/organizations/analytics/plugins`, part of the beta organization analytics) describes the plugin named in `plugin_name`, and it measures that plugin in three different units.

**Events.** `invocation_count` is the number of plugin invocations on the requested day. It counts calls, so one member who invokes a plugin twenty times adds twenty.

**People.** Two fields count distinct users. `install_count`, which is a number or null, covers the users who installed the plugin on the requested day. `distinct_user_count` is broader: it covers every user with recorded install or invocation activity for the plugin that day. A member who installed the plugin and never invoked it still counts, so this field should not be read as the number of people who ran the plugin.

**Sessions.** The objects `claude_code_metrics` and `cowork_metrics` each contain `distinct_session_plugin_used_count`. The first gives the number of distinct Claude Code sessions in which the plugin was invoked, and the second gives the same measure for Cowork. Either can be null on an aggregated row where a distinct count cannot be computed.

Date-range mode, which a request selects with `starting_date` and optionally `ending_date`, aggregates each row over a whole window. In that mode both `distinct_user_count` and `install_count` are recomputed as exact distinct counts over the window and are never sums of the per-day values. A member active on five days of the window appears once in `distinct_user_count`, whereas adding five single-day results would count that member five times.